An escape-room game master bot on Claude Haiku 5.5 drops its reasoning partway through sessions, and its author has been adding print statements all over the request builder to find the culprit. The bot is subject to preserved thinking, the Claude API check that invalidates `thinking` blocks when content sent before them changes.

The migration workflow's `prefix_diff.py` replaces the print statements. It compares a pair of requests from one conversation and prints attribution lines:

```
system[0] changed at char 78
messages[0] (user) content[0] (text) changed
messages[2] (user) content[1] (text) removed
```

Each line names one edit, and each edit has one site in the harness code. The first line points to a changed system prompt. The second shows that the opening user message was altered. The third says a text content block vanished from a later user message. The author now has three places to open.